**How do I follow just one thread of a Managed Agents session live on Bedrock?**

*My Managed Agents session on Amazon Bedrock has a thread I want to watch as it runs. Is there an endpoint for that?*

Yes. The Claude API beta for Managed Agents on Amazon Bedrock has an endpoint called Stream Session Thread Events:

```
GET /anthropic/v1/sessions/{session_id}/threads/{thread_id}/stream
```

It streams the events of one thread inside a session, delivered as server-sent events. Each message on the connection is a single event from that thread, such as a `user.message`. Put the session's ID and the thread's ID into the path, and read the events as they come in.